When an administrator's update to the Claude Desktop deployment configuration adds, changes or removes the inference endpoint, an identity provider endpoint, the telemetry collector, a managed MCP server's URL, or an organization-wide or per-group banner link, the Compliance API feed (`GET /v1/compliance/activities`) records it. Each affected setting gets an object with its path (`setting`), the host before (`previous_host`) and the host after (`host`). Version 1 of a configuration yields an object for each endpoint setting it states. These objects form the `endpoint_changes` array of the `claude_desktop_deployment_configuration_updated` activity.